Veterinary practice software from a small vendor sends two very different jobs to Claude Opus 4.8: labeling appointment requests and running a long agent that reworks the vendor's own code. The developer wants a dial for spending less on the first and getting more capability on the second.

That dial is the effort parameter, which trades capability for faster speed, lower cost and fewer tokens. Claude Opus 4.8 supports five levels:

- `low`: short, scoped or latency-sensitive work that is not intelligence-sensitive.
- `medium`: cost-sensitive work that gives up some intelligence to cut tokens.
- `high`: a balance of tokens and intelligence, and the minimum for most intelligence-sensitive cases.
- `xhigh`: the best setting for most coding and agentic cases.
- `max`: gains in some cases, with possible diminishing returns and overthinking.

Labeling can begin at `low` and the code agent at `xhigh`, with experiments refining both.